Ticket routing, as a Claude Platform use-case guide, collects best practices for two linked steps in customer support work. The first step is classifying a support ticket with Claude, and the second is routing that ticket. The advice is meant for handling tickets at scale. It is one of five in-depth production guides that Anthropic publishes for common Claude use cases.